**I keep seeing "PTC" in Claude deep-research setups. What is it, and how is it different from normal tool use?**

PTC is programmatic tool calling, a Messages API approach. Without it, Claude calls `web_search` or `web_fetch` directly and each result round-trips through the API. With it, Claude writes Python in a `code_execution` sandbox and calls search and fetch from inside that code. The results are handled there, and only the summary that the code prints returns to the conversation. The June 25, 2026 Claude Cookbook agentic search harness, which tests `claude-sonnet-5-5` through the Python SDK, works this way: `code_execution` is the only tool Claude calls directly, while `web_search` and `web_fetch` are marked as callable from code execution.